Nine cash flow lines in a three-statement model are drawn from an SEC filing's Consolidated Statements of Cash Flows:

| Model | Filing |
|---|---|
| Net Income | Net income |
| D&A | Depreciation and amortization |
| ΔAR | Changes in accounts receivable |
| ΔInventory | Changes in inventories |
| ΔAP | Changes in accounts payable |
| CapEx | Capital expenditures |
| Equity Issuance | Proceeds from issuance of common stock |
| Debt activity | Proceeds from / Repayments of debt |
| Dividends | Dividends paid |

The SEC Filings Data Extraction Reference in the 3-statement-model skill of Anthropic's anthropics/financial-services repository defines them.